A Unix socket file descriptor can reach a sandboxed Linux process in two ways that involve no new socket creation: inheritance from a parent process, and passing via `SCM_RIGHTS`. Operations on such descriptors remain possible under a filter that targets creation. According to the srt README, stopping creation is still enough to prevent unauthorized IPC (inter-process communication) in most sandboxing scenarios. This gap is listed as a security limitation of the seccomp filter in Anthropic Sandbox Runtime (srt).